**Decision Guide: Choosing a Zoom Plugin Skill for AI Companion Work**

The Zoom plugin for Claude, kept in the `partner-built` folder of Anthropic's knowledge-work-plugins repository, sorts Zoom AI Companion projects by the skills they need. Its "AI Companion Integration" guide supports the following choices.

**Is the content needed while the meeting runs?** Real-time transcripts come through the RTMS SDK, so live streaming points to the **rtms** skill. Control of AI features in an embedded meeting goes through the Meeting SDK and the **zoom-meeting-sdk** skill.

**Is it needed afterward, from a backend job?** Summaries and conversation archives are available over the REST API, and transcripts over its Cloud Recording part. The guide recommends **zoom-rest-api** for deterministic backend jobs, strict retry behavior and explicit endpoint control, and it assigns that skill to post-meeting summaries. A deterministic transcript pipeline adds **zoom-webhooks**. The webhook events that the guide listens for are `recording.transcript_completed`, which means the transcript is ready, `recording.completed`, which means recording processing is finished and may include a summary, and `meeting.ended`, which means a summary will be generated soon.

**Will an AI system pick its own tools?** Where an AI system must discover and invoke Zoom tools dynamically, the guide recommends **zoom-mcp**, the skill for agent search and tool invocation over meeting context.

**Are both needs present?** An architecture that requires stable API automation plus AI-driven retrieval and assistance should use **zoom-rest-api** and **zoom-mcp** together.

**Does the project depend on the AI Companion Panel?** API access there is limited, covering the archive only.